Step 0 and Step 0.5 are the two hard prerequisites of `/claude-api hillclimb`, the flow that iteratively improves a Claude-powered app against a fixed eval. They answer different questions. Step 0 confirms that a runnable eval exists. Step 0.5 proves that the eval can be climbed, which means ruling out a harness that reports misleading numbers. Passing the first does not imply passing the second, since a script can execute cleanly and still produce scores that cannot be relied on.